A plugin skill in Claude Cowork, such as `/start` from the Productivity plugin, is a starting point. It can be customized with a person's own practices and expertise, or the work done in a task can be saved as a new skill. This prompt covers both options:

```
Make what we've done in this task so far into a skill, or edit the /start skill with my feedback.
```

After a few minutes of conversation, the skill runs with that person's standards from then on.